Setting `--timeout-graceful-shutdown` on uvicorn bounds how long the server waits for open requests before it runs the ASGI lifespan shutdown. This matters for a FastAPI app hosting a Python webhook handler for self-hosted Claude Managed Agents workers (beta). The handler's `shutdown()` coroutine, which cancels the running tasks held in the `inflight` set, is awaited in the code after `yield` in the lifespan. uvicorn runs that code on SIGTERM, but only after letting open requests finish.

```python
async def shutdown() -> None:
    for task in inflight:
        task.cancel()
    await asyncio.gather(*inflight, return_exceptions=True)
```